Before an agent bulk-edits product prices, the owner of an online ceramics shop wants a yes-or-no prompt. Her developer needs a loop that asks once per action and behaves safely when nobody is watching.

Claude Managed Agents (beta) marks a tool-use event that awaits approval with `evaluated_permission` equal to `"ask"`, and the client replies with `user.tool_confirmation`. This Python runs in the session's stream loop for each tool-use event, where `confirmed` is the set of IDs already confirmed in this session:

```python
if event.evaluated_permission == "ask" and event.id not in confirmed:
    client.beta.sessions.events.send(session.id, events=[{
        "type": "user.tool_confirmation",
        "tool_use_id": event.id,
        "result": "allow" if approve(event) else "deny",
    }])
    confirmed.add(event.id)
```

The developer writes `approve()`. It can ask the owner or apply a rule, and it should deny when unattended. Subagents' requests are cross-posted to the primary thread, so the same loop handles them.